**WebFetch domain safety check on restricted networks**

Claude Code's WebFetch domain safety check sends each requested hostname to `api.anthropic.com`, and it runs regardless of the model provider. On a network that blocks `api.anthropic.com`, WebFetch requests therefore fail. They keep failing until the domain is allowlisted or `skipWebFetchPreflight: true` is set in Claude Code settings. `CLAUDE_CODE_DISABLE_NONESSENTIAL_TRAFFIC` has no effect on the check. Skipping the check means WebFetch no longer consults Anthropic's safety blocklist.